# Catching incomplete Claude requests before the program runs

A game studio generates dialogue for side characters from a Rust build tool. Their home-made request struct makes every field optional, so a teammate once forgot a needed field and nobody noticed until the overnight run failed.

The Anthropic Rust SDK (beta) moves that mistake to compile time. `MessageCreateParams::builder()` has a method for each request parameter, and code that leaves out a required parameter does not compile.

```rust
let params = MessageCreateParams::builder()
    .model(Model::ClaudeOpus5_6)
    .max_tokens(1024)
    .messages([MessageParam::user("Write a greeting for a tired blacksmith.")])
    .build();
let message = client.messages().create(params).await?;
```

Each setting is one chained call, and `build()` produces the value that `client.messages().create()` sends. With this builder in place, the studio can drop its custom struct, and a missing required parameter appears as a compiler error on the developer's machine.